# Change Request: Federation Rules for the Ticket-Triage Lambda Functions

**Background.** The ticket-triage service runs on AWS Lambda in production, staging and development, each under its own IAM role. It will call the Claude API through Workload Identity Federation (WIF): the function asks AWS STS `GetWebIdentityToken` for a signed OIDC token, and a federation rule decides whether that token can be exchanged for an Anthropic token.

**Proposed change.** Create three federation rules, one per environment. A single rule with a `subject_prefix` loose enough to reach all three roles was considered and rejected. Each environment should have its own rule with the narrowest `match` block that fits.

**First layer: the role.** Each rule's `subject_prefix` is a complete role ARN with no trailing `*`, which keeps other roles in the account from matching.

| Environment | `subject_prefix` |
|---|---|
| Production | `arn:aws:iam::123456789012:role/triage-prod` |
| Staging | `arn:aws:iam::123456789012:role/triage-staging` |
| Development | `arn:aws:iam::123456789012:role/triage-dev` |

**Second layer: the account.** Each rule also gets a CEL `condition` on the `aws_account` field, which sits inside the token's `https://sts.amazonaws.com/` claim. It pins the account ID and acts as a second check in case someone later misconfigures a prefix.

**Rollout order.** Deploy development first, then staging, then production, giving each function the ID of its own rule in `ANTHROPIC_FEDERATION_RULE_ID`.

**If a function is refused.** A failed exchange returns `401` with `authentication_error` and the message `Authentication failed`. The response is opaque, so it will not say why the exchange was denied. Read the deny reason on the authentication history page of the Claude Console, `https://platform.claude.com/keys/workload-identity?tab=history`, before editing any rule.